Priya runs a small online candle shop. Her card payments sit in one service, her subscription boxes in another, and her books in a third. She wants to ask about all of them in one conversation with Claude instead of opening each dashboard.

Windsor.ai for Finance addresses this. It is a Claude plugin made by Windsor.ai and listed in the Claude marketplace. According to its listing, it lets users report on payments, subscriptions and accounting from Claude, with the reporting done through Windsor.ai. It covers six services: Stripe, QuickBooks, PayPal, Xero, Chargebee and Braintree. If Priya's tools are among those six, the plugin can report on them. To get it, she opens the plugin's page at claude.com/marketplace/plugins/windsor-ai-for-finance and chooses "Add to Claude".